**Is the separator in gateway tool names a dot, a slash or a double underscore? I keep seeing long names for my MCP tools on Bedrock.**

None of those: it's three underscores. Claude Managed Agents on Amazon Bedrock (beta) gets its MCP tools through Amazon Bedrock AgentCore Gateway, and the gateway builds each name from the target (the service placed behind the gateway) and the tool:

```
<target>___<tool>
```

With a target named `tickets` that exposes `search_tickets`, the resulting name is:

```
tickets___search_tickets
```

Count the underscores when you write one of these names in an MCP toolset's `configs`. A version with two underscores matches no tool, and the API raises no error about it, so copying from the gateway's tool list is safer than typing.